**What goes in the body when creating a memory? Can it be blank?**

*I want to set up a placeholder file in my Claude API memory store and fill it in later. Is an empty one allowed, and what fields do I send?*

Empty memories are allowed. The body of Create a Memory, the Claude API beta endpoint `POST /v1/memory_stores/{memory_store_id}/memories`, has two parameters. `path` is a string that says where the memory lives, for example `/projects/foo/notes.md`. `content`, typed as string or null, is the UTF-8 text of the new memory. To create an empty memory, pass `""` as `content`:

```json
{
  "content": "",
  "path": "/projects/foo/notes.md"
}
```

For a memory with text from the start, put that text in `content` instead, up to 100 kB (102,400 bytes).